**Half our Claude spend happens in random chats and Claude Code. Can we label that work the way we label projects?**

Yes. Claude Enterprise has chat and session tags, which label work done outside claude.ai projects. They apply to chats and to sessions in Claude Code and Cowork. A tag is a key with a value, such as `cost_code` set to `CC-4410`.

Once that work carries a tag, a Usage and Cost Analytics API report can count it alongside your project usage, so one figure per cost code covers projects, chats and sessions together. Reports that include chat and session tags are in beta and are available to eligible Claude Enterprise organizations.